Five articles are listed under "Source Information:" when the Claude Cookbook's Claude and MongoDB RAG tutorial (March 6, 2024) runs its example question, "Give me the best tech stock to invest in and tell me why". That count is set on the retrieval side of the Python notebook, before the context reaches `claude-opus-5-5`. MongoDB considers 150 candidate documents and returns the top five matches. The field responsible for the five is `limit`, inside the `$vectorSearch` stage of the aggregation pipeline.

```python
"numCandidates": 150,  # Number of candidate matches to consider
"limit": 5,  # Return top 5 matches
```